**Pre-flight checklist before touching an MCP tunnel's domain or ID**

Work through these checks when a troubleshooting fix tells you that a Claude Enterprise MCP tunnel install holds a wrong domain or tunnel ID.

1. **Know what holds the bad value.** The setup component saved the domain and ID the first time it ran, and it has no way to check the domain. The correction has three stages, taken in order: edit the value, get credentials for the correct tunnel where needed, and deploy.

2. **Find someone who can open the tunnel's page.** That is an Owner or Primary Owner, who goes to **Organization settings > Tunnels** in claude.ai, at https://claude.ai/admin-settings/tunnels. The correct domain and ID are read from there.

3. **Check whether the tunnel is a research preview tunnel.** Any one of these signs on its page marks it:
   - a **Beta** badge
   - a **Beta token**
   - no **Connect tokens** section

4. **If it is, check the release.** The procedure covers such a tunnel only from release 3.0.0 onward. With anything earlier, stop here, and either follow the upgrade from research preview or contact your Anthropic account team.

5. **If Argo CD manages the install, turn off automated sync.** Do this before any edit, since automated sync deploys each change immediately and the edited value must stay undeployed during the credentials stage.

6. **Also on Argo CD, handle `setup.skip`.** Write down its current value, then set it to `false`.

Items 5 and 6 are specific to Argo CD. A plain Helm or Docker Compose install moves from item 4 directly to editing the wrong value.